**Q: My Claude Code link in our GitHub wiki shows up as plain text. A Markdown link is a Markdown link, so I must have a typo somewhere?**

A typo isn't needed to cause this. GitHub-rendered Markdown does not allow the `claude-cli://` scheme that Claude Code deep links use (these are URLs that open a Claude Code terminal session). In a GitHub README, issue or wiki, the link shows only its label, with nothing to click and the URL removed.

To share the link on GitHub anyway, put the URL in a code block so readers can see it and paste it into their browser's address bar:

```text
claude-cli://open?repo=acme/payments&q=review%20open%20PRs
```

For a clickable link, host the document on a platform that allows custom URL schemes.